A freelance copywriter has been asked by a travel client to explain why traffic slipped. She has keyword figures, link counts and ranking numbers in mind, but she is no analyst, and separate reports leave her unsure how the pieces relate.

The Ahrefs plugin in the Claude marketplace addresses this kind of problem. Its listing says that Claude "combines multiple Ahrefs analyses in a single conversation". It names three things Claude does along the way: asking clarifying questions, cross-referencing data points, and turning complex SEO (search engine optimization) metrics into actionable insights.

For the copywriter, this means describing the client's problem in one conversation once the plugin is added. By the listing's account, Claude may ask her to clarify the request, checks data points from the different analyses against one another, and turns the metrics into insights she can act on.